The engineers at a ticketing company for live events have their cloud accounts on Google Cloud, while a recently acquired sister team builds on AWS. Both want an agent whose actions can be held for sign-off, and they ask whether the same feature exists in both places.

It does. Permission policies, which control which tool calls an agent can run, are part of Claude Managed Agents. The product is in beta and uses the beta header `managed-agents-2026-04-01`. It is offered in beta on four platforms:

- the Claude API
- Amazon Bedrock
- Claude Platform on AWS
- Claude Models on Google Cloud (Anthropic managed)

The sister team should note that some behavior works differently on Amazon Bedrock. There, an agent toolset or MCP toolset sent with no permission policy gets `auto`, or `always_ask` where `auto` isn't available.